**If I switch on "automatically approve" in Claude in Chrome, nothing reviews what Claude does anymore. Is that how it works?**

No, a review remains in place. With "automatically approve" selected in the Claude in Chrome extension, Claude works through a task without stopping for permission at every step. Before anything consequential, such as submitting a form, sending a message, or downloading a file, a separate check compares the action with what you originally asked for. Any action that doesn't match your request is blocked. Anthropic described this behavior on August 12, 2026, and noted that its safeguards meaningfully reduce the risk of prompt injection (hidden instructions in web content that redirect Claude) but cannot eliminate it.